A customer who phones or walks in brings no digital source, a record typed in by hand has an empty source field, and a completed form may never turn into a record. Each case lowers the ad-driven results a CRM shows compared with what the ad platform reports. According to the ad-manager skill of Anthropic's Small Business plugin, the two counts are never going to agree, and Claude should read the difference as information rather than as a mistake.